An empty `allowed_hosts` list silences the web tools of a Claude Managed Agents (beta) agent whose environment uses `limited` networking. Web search then yields no search results and web fetch yields no pages. The list applies to these two tools even though they run outside the sandbox, the place where bash commands and file writes execute. Adding the hosts that the agent needs to `allowed_hosts` is the fix.